`docker compose run --rm -T setup` issues a server certificate from your new certificate authority (CA) on a Docker Compose Claude Enterprise MCP tunnel with a self-supplied CA. Run it from the deployment directory, on the first host if you added hosts, with `/path/to` pointing at the new CA:

```bash
sudo install -m 0400 -o 65532 -g 65532 /path/to/ca.crt /path/to/ca.key data/own-ca/ &&
  docker compose run --rm -T setup
```

The `install` half overwrites the old CA's files. Before the first run only, save the old `ca.crt` in your secrets manager with the old `ca.key`. Going back requires both, so keep them until the old CA is revoked.